**Q: I found benchmark numbers on how Claude cost levers perform. Can I put them straight into our savings forecast?**

Use them to anticipate the shape of your results, and get the actual figures from your own app. Numbers about Claude cost levers, such as model choice and effort, that were measured on representative benchmark evals tell you roughly what pattern to expect. They describe those benchmarks, and your workload is a different one.

Always re-measure on your own eval, the scored test set that reflects your app's quality. Confirm first that prompt caching is healthy, since a broken cache makes cost measurements inaccurate, and then base the forecast on the cost and score you record.